The Valuecase App, a Claude marketplace listing that connects Claude to a Valuecase workspace, includes a set of content-editing tools. They are `add_or_edit_content_items`, `edit_content_item`, `delete_content_items`, `insert_asset_library_item` and `get_content_editing_guide`. Between them they cover adding, editing and deleting content items, inserting an item from the asset library, and fetching a guide to content editing.